A fifth-grade teacher has a lesson on melting ice and wants three versions of the worksheet. Her worry is that each version will sit at one flat difficulty: the easier sheet easy from start to finish, the harder sheet hard from the first line.

The `k12-lesson-differentiation` skill, in Anthropic's GitHub repository anthropics/k12-teacher-skills, covers this with rule R7 of its science reference, `references/science.md`. R7 is called within-level progressive scaffolding, and it says: "Each level's worksheet sequences tasks with progressive cognitive demand." Demand therefore climbs inside every tier, not only between tiers. For below-level students, R7 sets a fade pattern that reduces printed supports from the observation task through to the reflection prompt. For above-level students, it sets a quality test that an extension must require new thinking. Her three worksheets each get harder as students work down the page.